**Q: Our channel likes answers in a certain format, and we have our own list of who owns what. I figured everything Claude Tag should know goes in the skills repo. Should I open a PR?**

Skip the PR, because those items belong in channel memory. The skills repository is a git repository of shared instructions, and its skills reach every channel under the scope, so your team's preferences would spread beyond your channel.

Channel memory is the place for a channel's preferred output format, a one-off decision that the channel made, and who owns what in the team. Save the repository for reusable material: how to call a specific API correctly, a runbook any team would reuse, or tool gotchas such as pagination and rate limits.